Partial output can look good enough to earn credit, but a Claude eval must not pass it when the response ended in one particular stop and the application failed to recover. Such an attempt is not logged as an error either. It is a graded outcome, tracked under a dedicated metric in the way refusals are. The stop in question is `schema_enforcement_failed`, and this handling covers the occurrences that the app leaves unrecovered.